**Is there a programmatic way to check a plugin marketplace for validity? Some of ours are packaged as archives and others live in repos.**

The Anthropic TypeScript SDK has one validation method for each form, both on the beta resource `client.beta.organization.pluginMarketplaces`:

```ts
client.beta.organization.pluginMarketplaces.validateArchive({ ...params })
client.beta.organization.pluginMarketplaces.validateRepository({ ...params })
```

For an archive, `validateArchive` sends POST /v1/organizations/plugin_marketplaces/validate_archive. For a repository, `validateRepository` sends POST /v1/organizations/plugin_marketplaces/validate_repository. Neither method takes a marketplace ID as a positional argument, only the params object. Whichever one you call, the result is a `BetaPluginMarketplaceValidationReport`, so one piece of code can process the reports from both.